Peec AI, a brand-visibility plugin for Claude, has tools that fall into two groups by name. Five are listing tools, each beginning with `list_`: `list_projects`, `list_brands`, `list_prompts`, `list_topics` and `list_tags`. The other three are report tools, each beginning with `get_` and ending in `_report`: `get_brand_report`, `get_domain_report` and `get_url_report`. Together the two groups account for the plugin's eight tools.